A narrower AWS organization policy exception, for Enterprise Frontier Safeguards (EFS, beta) customer-owned storage on Amazon S3, allows `sts:AssumeRole` and `sts:SetSourceIdentity` from Anthropic's IAM roles prefixed `anthropic-storage-broker-` or `anthropic-review-broker-`. It should be enough, yet Anthropic has seen the Claude Console's **Test setup** pass only with the account-wide exception. The test also never tries the `review` role, so a pass says nothing about whether your exception covers `anthropic-review-broker-`.